**Q: I opened the files for the Operations plugin in Anthropic's knowledge-work-plugins repo and keep seeing things like `~~ITSM`. What do the double tildes mean?**

They mark a placeholder. Files in the Operations plugin write `~~category` to stand for whatever tool you have connected in that category, so the text doesn't have to name a product. The plugin's CONNECTORS.md gives this example:

```
~~ITSM
```

That reference might mean ServiceNow, Zendesk, or any other service management tool with an MCP server, which is how the plugin connects to a tool. If your team has connected Zendesk, `~~ITSM` refers to Zendesk. On a team that has connected ServiceNow, the same text refers to ServiceNow.